Would a 600k-word archive fit in a single request to Claude Sonnet 5.6? By the rough estimate it would not, because that model's 1M-token context window corresponds to about 555k words or 2.5M Unicode characters. An older rule of thumb of about 750k words per 1M tokens suggests otherwise, but it describes models from before the current tokenizer, which Claude Opus 4.7 introduced.